Every 24 hours, Claude refreshes a synthesis of key insights from the chat history of a user on the legacy memory experience, which a few Team and Enterprise organizations still have. New standalone conversations draw context from it. Chats in projects are left out, and each project instead gets a memory space and summary of its own, separate from other projects and from non-project chats. These two pieces are the memory summary and the project memory and summary.